**Building a Claude request with separately cached tools, instructions, documents and chat**

To give tools, instructions, documents and conversation their own cached segments in a Claude Messages API call, write the system prompt as a list of two text blocks, with instructions before documents. Then mark the end of each segment: the final tool, both system blocks, and the last user message's text block. The marker that prompt caching reads is `cache_control` with `{"type": "ephemeral"}`. Here is a Python SDK version with a single tool, which is also the last one:

```python
client = anthropic.Anthropic()

tools = [
    {
        "name": "search_documents",
        "description": "Search through the knowledge base",
        "input_schema": {
            "type": "object",
            "properties": {"query": {"type": "string", "description": "Search query"}},
            "required": ["query"],
        },
        "cache_control": {"type": "ephemeral"},  # breakpoint 1
    }
]

system = [
    {
        "type": "text",
        "text": "Always search for relevant documents before answering.",
        "cache_control": {"type": "ephemeral"},  # breakpoint 2
    },
    {
        "type": "text",
        "text": "Here are the relevant documents for this conversation: ...",
        "cache_control": {"type": "ephemeral"},  # breakpoint 3
    },
]

messages = [
    {
        "role": "user",
        "content": [
            {
                "type": "text",
                "text": "Can you search for information about Mars rovers?",
                "cache_control": {"type": "ephemeral"},  # breakpoint 4
            }
        ],
    }
]

response = client.messages.create(
    model="claude-opus-5-6",
    max_tokens=1024,
    tools=tools,
    system=system,
    messages=messages,
)
```